**Questions and answers: is my local MCP server working in Claude Code?**

These answers use the Playwright MCP (Model Context Protocol) server, a local program that gives Claude a browser, registered with `claude mcp add playwright -- npx -y @playwright/mcp@latest`.

**The command printed `Added`. Is the server running?**
Not necessarily. The confirmation means that Claude Code saved the entry. Whether the start command actually runs is a separate matter, which `claude mcp list` checks.

**Why does `claude mcp list` show `✘ Failed to connect` right after adding?**
For a server that starts through `npx`, the package may still be downloading during the first check. Wait a moment and run the command again. The status becomes `✔ Connected` when the download is done. A failure that persists after a couple of retries calls for further troubleshooting.

**Can I check from inside a conversation?**
Yes. In a `claude` session, `/mcp` lets you check and manage servers that are already added.

**How do I know that Claude is really using the server?**
Two signs appear. A browser window opens where you can watch the work, and the tool calls in Claude's output are labeled with the server name `playwright` plus the action, for example `browser_navigate`.

**What is a good first task?**
Try `Use playwright to open https://example.com and tell me the page title`. After that, have Claude follow a bug report one step at a time, or confirm that a page on your local dev server still renders after a change.